**Three settings, each available in three places, for a Java client**

An API key, an access token and a base URL can each reach the Anthropic Java SDK through the environment, a system property or code. For the key, those routes are `ANTHROPIC_API_KEY`, `anthropic.apiKey` and `apiKey()`. The token uses `ANTHROPIC_AUTH_TOKEN`, `anthropic.authToken` and `authToken()`. The URL uses `ANTHROPIC_BASE_URL`, `anthropic.baseUrl` and `baseUrl()`. Leave the URL unset and it falls back to `"https://api.anthropic.com"`; the key and the token have no default value.

```java
// Reads the system properties or the environment variables
AnthropicClient client = AnthropicOkHttpClient.fromEnv();
```